**Q: What fields go in an `sshConfigs` entry for Claude Desktop on 3P?**

Each entry describes one SSH connection offered in Code. Three string attributes are required:

- `id`: your own identifier, unique in the list. A user's entry with the same ID in Claude Code's user settings replaces yours.
- `name`: shown in Code's environment menu.
- `sshHost`: host, user@host, or an alias from the user's `~/.ssh/config`.

Optional are `sshPort` (integer, 1 to 65535), `sshIdentityFile` (path of a private key file on the user's device) and `startDirectory` (the host folder where sessions start, beginning with `/` or `~/`).

```json
{
  "sshConfigs": [
    {
      "id": "build",
      "name": "Build server",
      "sshHost": "dev@build.corp.example.com",
      "sshPort": 22,
      "startDirectory": "~/projects"
    }
  ]
}
```

The host must also pass `sshHostAllowlist`.